**Auto mode's permission classifier in Claude Code 2.1.210**

The permission classifier used by auto mode in Claude Code received a new default model in version 2.1.210, released July 14, 2026. For external sessions, the classifier defaulted to Sonnet 5. That choice was validated on the first request of the session and then pinned, meaning it stayed fixed for the rest of that session.